**One user question in my app triggers six API calls to Claude as tools run. With a 64,000-token task budget, is that six separate allowances?**

It is a single allowance. A task budget (beta on the Claude API, header `task-budgets-2026-03-13`, models such as `claude-opus-5-6`) covers one agentic turn, also called an agentic loop. A turn is everything Claude does in response to one user message that carries no tool results, and it can span several requests.

In your app the user's question opens the turn. The five follow-up requests return `tool_result` blocks, so they continue that turn and share its 64,000 tokens. A new turn with a fresh budget begins at the next user message without tool results, although today the countdown still counts earlier turns' history while it remains in the context.